**`end_turn` idles as the completion signal for workflow runs**

`session.status_idle` with `stop_reason` `end_turn` marks completion in a Claude Managed Agents (beta) session that uses dynamic workflows, provided no run is open. The session withholds this idle until the agent has read the ending notice, which the server sends it after a run ends. The agent can start another run in that turn, so check the open runs again at each such idle. In Python, with `open_runs` holding the IDs of runs not yet ended:

```python
if event.type == "session.status_idle":
    done = not open_runs and event.stop_reason.type == "end_turn"
```